**A restart prompt after Anthropic enables the web import**

People who already belong to a Claude for Government organization get a request from Claude Desktop to restart when Anthropic turns on the Claude for Government Web import for that organization. The import is the feature that copies a user's conversations and projects from the retired web app. The time those users have to restart is set by the agency's restart deadline.